For a company with Legacy ZDR, accepting the end-customer zero data retention (ZDR) terms in Anthropic's Verification Portal is the action that turns on access with ZDR to the Claude models those terms cover. End customers are the company's own customers. The access isn't confined to one workspace: it covers every workspace without 30-day retention in the organizations that serve end customers. The "Separate eligible traffic" guidance should be read before accepting.